Jonas, a freelance photographer, receives a link to a client's campaign brief written in Claude. He can read it but not type in it. He spots a wrong shoot date and figures he can get around the restriction by asking Claude to fix it for him.

That won't work in Claude Docs, Claude's feature for shared documents. Claude works on a doc only when a signed-in person asks it to, and it always acts with the permissions of the person who asked. It can't do anything that person doesn't have permission to do. Because Jonas has only view access, Claude can't edit the brief on his behalf.

The date gets corrected when someone with edit access types the change or asks Claude to make it. Jonas could do either himself if the doc's owner, the person who created it, gave him edit access.